**Annotated configuration: one agent, one advisor, no delegation**

This Python SDK call creates an agent on Claude Managed Agents (beta, header `managed-agents-2026-04-01`) that does all of its work itself and asks a second model for guidance. It doesn't apply to Amazon Bedrock, which has no advisor models and no `multiagent_20261001` type.

```python
agent = client.beta.agents.create(
    name="Backend engineer",
    model="claude-sonnet-5",
    system="You implement backend features end to end. Consult the advisor before major backend design decisions.",
    multiagent={
        "type": "multiagent_20261001",
        "advisor": {"type": "enabled", "model": "claude-opus-5-6"},
        "subagents": {"type": "disabled"},
        "workflows": {"type": "disabled"},
    },
)
```

**`system`.** The advisor offers the session's primary thread strategic guidance mid-turn, for planning, for obstacles, or for a review before finishing. The second sentence says when to seek it.

**`advisor`.** A new agent created without this entry has no advisor, since the default is disabled. The enabled object takes exactly `type` and `model`. The Messages API advisor server tool's `max_uses`, `max_tokens` and `caching` have no counterpart in it.

**The two models.** The advisor must clear a minimum capability level and be at least as capable as the agent's model, per the advisor tool's model compatibility table. A bad pairing returns a 400 validation error on save and on session creation. If it has become invalid when a consultation starts, that consultation fails and the session goes on.

**`subagents` and `workflows`.** Delete these two lines and both default to enabled, which lets the agent delegate to inline agents and start workflow runs.

**If you enable them later.** The advisor can't go in `subagents.predefined_agents` or `workflows.predefined_agents`. While it is enabled it reserves `anthropic.advisor`, and listing an agent with that literal name is a 400 validation error. Each consultation thread uses the name: `agent_name` on lifecycle events, `from_agent_name` on the advice delivery.